**Logging in outreach-composer**

The outreach-composer skill in Anthropic's small-business plugin ends its workflow by logging every touch, meaning each outreach message. When HubSpot is connected, Claude records what was sent, when, to whom, and where the message sits in the sequence. Without a CRM, it keeps the record in a file so the next run knows who has already been contacted. The skill calls contacting someone twice with the same opener "a visible, avoidable mistake."